**The Resolume Wire MCP Server works with any version of Wire, right? And what does it actually do?**

No, it has a minimum version. The listing for the Resolume Wire MCP Server in the Claude marketplace says "Requires Resolume Wire 7.26+", so an installation older than 7.26 falls short of that requirement. As for its function, the listing says the server lets AI assistants control Wire in real time. Its stated use is building and managing your node-based patches through natural language, which means you tell the assistant in plain words what to create or change in a patch. Check that your copy of Wire is at version 7.26 or newer before adding the plugin to Claude.